Checkout does not take place inside the Claude conversation when shopping through this plugin. At the point of ordering, Claude sends the user straight to one of two places to finish the purchase: the Glovo app or Glovo's website. This is how the ordering step works for Glovo in Claude, as described on the Glovo plugin's page in the Claude marketplace.